**Q: I'm digging through our git history and see a big rename commit from late January 2025, right when we added citations with the Anthropic Java SDK. What happened in that release?**

That matches version 0.1.0-alpha.10 of the Anthropic Java SDK, released on 2025-01-29. It added API support for citations, and it also included a breaking change that gave union variants better method and variable names. A union variant is one of the alternative shapes that a union type can hold, so code referring to the old names was affected. The release added a few client methods as well: a `close` method, plus `_queryParams` and `_headers` methods. Version 0.1.0 followed two days later, on 2025-01-31.